A paralegal needs a short name for a new employment dispute involving someone called Smith, and he worries that a similar dispute could arrive a few years later and cause confusion.

The Litigation Counsel Plugin (`litigation-legal` in the anthropics/claude-for-legal GitHub repository) identifies each matter by a slug, a short name with a fixed convention: lowercase letters, hyphens between words, and the year at the end. The plugin's `matters/_README.md` gives these examples:

```
acme-v-us-2026
ftc-inquiry-2026
employment-smith-2026
```

The year addresses his worry, because it keeps the slug stable even if a similar matter arises later. The matter's folder under `matters/` must match the slug exactly, so a matter with the slug `employment-smith-2026` lives in `matters/employment-smith-2026/`, with no capital letters or spaces in the name.